A developer of a spreadsheet-analysis assistant wants to see for himself what happens when a conversation's instructions change midway. His model, Claude Opus 5.5, might reject such a request or might accept it, and he would like to trigger the situation on purpose.

Claude Fable 5.1, Claude Opus 5.5, Claude Sonnet 5.5, and Claude Haiku 5.5 can give either a 400 error or no error when a thinking block fails the prefix check, the Claude API's test that `system`, `tools`, and earlier messages are unchanged. To test a request:

1. Start from a conversation containing a thinking block that the model produced.
2. Add a `system` prompt, or edit the existing one. The block now fails, because `system` changed after Claude produced it.
3. Send the conversation to that same model with the beta header `thinking-binding-controls-2026-08-01`, leaving `prefix_mismatch_behavior` unset.

The response shows which case this one request got.